**Q: Done with a Claude Managed Agent. How do I archive it from PHP and log when that happened?**

Use `$client->beta->agents->archive()`, part of the PHP SDK's beta namespace, and give it the agent's ID. The call returns an object with an `archivedAt` date, which you can format for your log:

```php
$archived = $client->beta->agents->archive($agent->id);
echo "Archived at: {$archived->archivedAt->format(DateTimeInterface::ATOM)}\n";
```

In that snippet `$agent->id` is the ID returned when the agent was created with `$client->beta->agents->create()`. If you stored the ID at setup time, pass the stored value instead. Take the timestamp from the object that `archive()` returns, `$archived` here, and call `->format(DateTimeInterface::ATOM)` on its `archivedAt` property to get a string.